Before Anthropic ever validates a request to Claude Models on Google Cloud (Anthropic managed), two checks run on Google's side: one on the Google Cloud credentials, and one on whether the caller has the IAM permission that the request requires. A service account lacking that permission gets an HTTP 403 error from Google Cloud. Only after those checks is the request forwarded to Anthropic. The component doing this work is Google Cloud's gateway, `claude.googleapis.com`.